**Worked Example: From Demand Letter to New Matter**

Suppose an in-house lawyer receives a letter from a supplier that demands payment and cites a statute and two cases. She runs `/demand-received`, the triage skill in the litigation-legal plugin of Anthropic's claude-for-legal repository. The stages below follow the skill's instructions to Claude.

*The citations.* The statute and the cases appear in the triage with flags. The skill does not validate them; it leaves the lawyer to confirm through a citator that they are good law, or to check them with outside counsel. According to the skill, inventing legal analysis on an inbound demand is malpractice exposure.

*The recommendation.* Assume the triage recommends opening a new matter. The skill surfaces that recommendation and does not make the call itself, so the decision rests with the lawyer.

*The closing options.* The skill ends with a next-steps decision tree, as defined in the `## Outputs` section of the plugin's CLAUDE.md. Its five default branches are draft the X, escalate, get more facts, watch and wait, and something else. Claude is told to tailor the options to what this triage produced, because the defaults are "a starting point, not a lock-in." The lawyer picks the branch.

*The handoff.* If she confirms that she wants a matter, the skill directs Claude to pass the work to `/matter-intake` with the supplier as counterparty, the type, and an initial theory framed defensively, all pre-populated. The origin of the matter is recorded as an inbound demand:

```yaml
source: demand-letter
```